**Q: siege short tail, verify worker never answers. Then what?**

The math-proof plugin's siege skill has a fallback for that. In the SHORT proof tail, the abbreviated closing phase used when the goal is already certified by two verify queries, the commit wave contains only DIR/r3_verify.md (DIR is the run directory). The wave gets one re-run if that query goes unanswered. Should it still end with no DIR/r3_verify.answer.md, the run switches to the FULL tail from step (g), select, onward, so a select judge, a full commit wave and finalize follow. The switch is noted as "tail: short, then full — no verify answer".